To finish a sign-in on the same device that began it, keep both ends of the browser trip in the app. Generate and save `state`, `nonce`, and the code verifier locally, launch the browser at the authorization URL, catch the callback in the app, and verify `state` and `iss` there. If yours is a confidential client, the app lacks the client assertion required for a pushed authorization request, so the values travel in the URL. This is how a waiting app completes Sign in with Claude, which is in beta.